**How a client authenticates under MCP's OAuth Client Credentials extension**

The OAuth Client Credentials extension for the Model Context Protocol (MCP) lets a client authenticate with application-level credentials rather than credentials delegated by a user. Those credentials are either a client ID and secret or a signed JWT assertion. The client proves its identity directly to the authorization server, and the authorization server issues an access token. No browser redirect and no user interaction take place.